Federated tokens are the credentials that workloads obtain through Workload Identity Federation (WIF) on Claude Platform, and they act as a service account, not as a user. Such a token cannot manage the organization's admins: inviting an admin, changing one and removing one are all outside its permissions. This is one of the ways in which a federated token differs from a token issued through a person's own login, which acts as that user.